An argument has stalled a travel agency's chat project. One engineer wants the browser to keep the conversation history and resend it with each turn; another wants a custom backend that stores messages and executes the agent's commands.

The chat app quickstarts for Claude Managed Agents (beta) show a division of labor that settles it. In all three (Vercel's Chat SDK, assistant-ui and CopilotKit with AG-UI, under `managed-agents/` in the `anthropics/claude-quickstarts` repository), the chat framework renders the chat surface. A managed session, meaning a running agent instance within an environment, runs the agent loop on the server side and has three duties: it holds the transcript, it runs tools in a sandbox, and it streams events.

Following this pattern, the agency's front end sends user turns and renders the events that come back. History and tool execution stay with the session.